# Pull request feedback: switching advisor caching on at the third call

The change under review belongs to a Python agent loop that uses the Messages API advisor tool (beta header `advisor-tool-2026-03-01`), through which an executor model consults a stronger advisor model. It rebuilds `tools` before every request:

```python
def build_tools(advisor_calls_so_far):
    tool = {
        "type": "advisor_20260301",
        "name": "advisor",
        "model": "claude-opus-5-6",
    }
    if advisor_calls_so_far >= 2:
        tool["caching"] = {"type": "ephemeral", "ttl": "5m"}
    return [tool]
```

**What the author got right.** The `caching` field enables prompt caching of the advisor's own transcript across calls in one conversation. With two or fewer advisor calls, the cache write costs more than the reads save. Break-even comes at roughly three calls, and the benefit grows after that.

**What is wrong.** The setting is meant to be chosen once and left alone for the entire conversation. Toggling it mid-conversation causes cache misses. Each toggle also edits `tools`, and that edit can make the following request return a 400 error.

**Requested change.** Decide at the start, from the kind of task: on for long agent loops, off for short tasks.

```python
def build_tools(long_running):
    tool = {
        "type": "advisor_20260301",
        "name": "advisor",
        "model": "claude-opus-5-6",
    }
    if long_running:
        tool["caching"] = {"type": "ephemeral", "ttl": "5m"}
    return [tool]

tools = build_tools(long_running=True)  # built once, reused for every request
```

With `caching` on from the beginning, the first advisor call writes an entry, and each later call reads the stable prefix and pays only for the newly appended segment.